**Computing the total input tokens of a request**

Finding how many input tokens a Claude Messages API request contained takes an addition, because the count is split three ways: tokens written to a cache entry, tokens read from the cache, and a third input count. The two cache figures can be null in a Message, which the calculation has to allow for. All three come from the `usage` object and combine like this:

```
input_tokens + cache_creation_input_tokens + cache_read_input_tokens
```